**I'm new to the Zoom Video SDK on Windows. Why would anyone render the video themselves when the SDK can do it for them?**

Self-rendering gives your code the actual frames. The SDK's Raw Data Pipe delivers YUV420 frames to your application, whereas the Canvas API draws straight into your window and exposes none of them. The Windows Video SDK guide in the partner-built Zoom plugin, found in Anthropic's knowledge-work-plugins repository, lists five advantages for the Raw Data Pipe:

- You have full access to the raw YUV frames.
- You can apply custom video effects.
- You can process the video for AI/ML.
- You can record to custom formats.
- You can composite multiple streams.